**Q: I've built plenty of webhook handlers. For a bridge between Slack and Claude Managed Agents, what should I dedupe on, and when do I mark an event as done?**

Dedupe on both providers' ids. Anthropic retries a failed webhook delivery with the same top-level `event.id`, and Slack retries with the same `event_id` inside the body. The claude-quickstarts Slack bridge guide treats `event.id` as the idempotency key on the Anthropic side.

Timing matters for that Anthropic id: mark it handled only once handling has finished. If your handler threw partway through, the retry has to be processed. Marking the id on arrival would make you discard that retry as a duplicate, and the agent's reply would be lost.